Claude Desktop on 3P (Claude Desktop on a third-party provider) needs three things moved by hand when users arrive from Claude Enterprise:

- **Memory:** an export contains it, but the import brings over chats and projects, so the user copies memory manually.
- **Personal instructions:** the text is copied from Instructions for Claude in claude.ai settings, called Instructions in the newer Settings layout.
- **Skills users built:** these are downloaded from Customize > Skills. Admins can share skills with everyone through a plugin marketplace.